**My Claude Managed Agents session stopped because it hit its spending limit. How do I check what state it's in and what it cost?**

Retrieve it. A session that hits its budget pauses with stop reason `budget_reached`, and `sessions.retrieve` returns its status (`idle`), the list cost so far, the cap, token counts and active seconds. In the Python SDK (`anthropic>=0.121.0`, beta header `managed-agents-2026-04-01`), where `session` is the object `sessions.create` returned:

```python
import anthropic

client = anthropic.Anthropic()
BETAS = ["managed-agents-2026-04-01"]

paused = client.beta.sessions.retrieve(session.id, betas=BETAS)
print(paused.status)
print(paused.usage.list_cost.amount, paused.budget.max_list_cost.amount)
print(paused.usage.input_tokens, paused.usage.output_tokens)
print(paused.usage.active_seconds)
```

Both cost amounts are integer strings in cents. The cost can sit slightly above the cap: the Claude Cookbook budget example showed $0.12 spent against a $0.10 cap. The cap is enforced between model requests, so the request that crosses the line finishes before the pause.